A platform engineer is copying a sample integration into his company's repo, plans to reorder the handler, and has a credential rotation scheduled for Friday. He wants to know what he must not break.

For the Linear × Claude Managed Agents bridge quickstart (`managed-agents/linear` in anthropics/claude-quickstarts), skill.md gives forkers two ordering rules about `linear_route_sig`, the signature proving the bridge created a session's reply route. The verify call stays between the metadata read and the first Linear call, so nothing is posted unverified. The delete of the signature stays after the delivery.

The rotation has a cost too. The signing key is derived from `LINEAR_CLIENT_SECRET`, so rotating that secret invalidates the signatures of sessions that are still running. Their replies are dropped, and a log line records it.